**Masking a header in the check while the host still receives it**

A header that the destination host needs can keep its real value on the way to that host while Anthropic's request check sees only `redacted-by-agent-proxy`. Your request hook, the executable named `request` that runs before the check, also reads the real value. In Claude Code's self-hosted Agent Proxy, you get this behavior by naming the header in the `SELF_HOSTED_AGENT_PROXY_REDACT_HEADERS` environment variable. Relayed GitHub traffic is outside its reach. If the destination is one of Anthropic's own hosts, Anthropic or the provider serving that site receives the actual value anyway.